An agent that answers questions about open-source libraries can install packages and call its external tool servers without trouble, yet every web lookup comes back empty. Its Claude Managed Agents environment, the template for its container, has this networking block:

```json
{
  "networking": {
    "type": "limited",
    "allow_package_managers": true,
    "allow_mcp_servers": true
  }
}
```

The block lists no hosts, and that explains the symptom. Under `limited` networking, `allowed_hosts` governs the `web_search` and `web_fetch` tools, and when it lists no hosts, no call to either tool returns a page or a search result.

The two `true` values do not help. `allow_package_managers` permits registries such as PyPI and npm, and `allow_mcp_servers` permits the agent's configured MCP server endpoints, but neither adds any hosts for `web_search` or `web_fetch`. The developer has to name each site the agent should read in `allowed_hosts`.